**anthropics/claude-tag-plugins**

The GitHub repository anthropics/claude-tag-plugins is a collection of plugins for @claude, also called Claude Tag. The plugins connect the agent to common SaaS (software-as-a-service) products, among them Jira, Datadog, Notion and Snowflake. The repository packages every service as a separate plugin, which lets a workspace connect exactly the services it uses. A team that works only in Jira and Datadog, for example, can install those two plugins and leave the rest out.